Porting a project-name lookup for Claude Enterprise cost reports from one SDK language to another means changing capitalization. The report row's project ID, `claude_project_id`, ends in `Id` in Java (`claudeProjectId`) but in `ID` in PHP (`claudeProjectID`). The ID returned by Get Chat Project Usage or Get Project Usage, `project_id`, follows that split too: `projectId` in Java, `projectID` in PHP. Both languages write `project_name` as `projectName`. C# and Go capitalize the first letter: `ClaudeProjectID`, `ProjectID` and `ProjectName`.